**`addSystemMessageOfBlocks` and the other block-list builder names (Claude API, Java SDK v3)**

`addSystemMessageOfBlocks` is the v3 name for adding a system message from a list of blocks, and it is the one rename that doesn't end in `ContentBlockParams`:

| v2 | v3 |
| --- | --- |
| `addUserMessageOfBlockParams` | `addUserMessageOfContentBlockParams` |
| `addAssistantMessageOfBlockParams` | `addAssistantMessageOfContentBlockParams` |
| `addSystemMessageOfBlockParams` | `addSystemMessageOfBlocks` |

The v2 beta methods, such as `addUserMessageOfBetaContentBlockParams`, map to these same v3 names. The renames apply on the builders of `MessageCreateParams`, `StructuredMessageCreateParams`, `MessageCountTokensParams`, and `BatchCreateParams.Request.Params`.